Marcus maintains an internal Java dashboard that shows Claude usage figures, spending caps and who holds which role. His manager has asked him to get those calls off pre-release interfaces before the next quarter.

Version 3.4.0 of the Anthropic Java SDK (2026-11-02) is the release that allows it. It added generally available (GA) methods for analytics, spend limits and RBAC, meaning role-based access control. Marcus upgrades to 3.4.0 or later and switches the dashboard's calls to the GA methods.

The release brought further additions worth checking against his code. Two session error types appeared, `tool_use_limit_reached_error` and `compaction_limit_reached_error`, so code that branches on session errors has two more cases. External Keys and Workspaces both gained a `user_profile_id` field, which the dashboard can read if it lists those resources.